**Q: I'm reviewing the AthenaHQ plugin for Claude before my team adopts it. Which of its tools add, edit or approve things?**

The plugin's Claude marketplace listing names these tools of that kind:

- `add_brand_facts`
- `approve_brief`
- `create_content`
- `create_location`
- `create_pillar`
- `create_prompts`
- `create_saved_view`
- `create_topic`
- `edit_content`

The names line up with two of the plugin's key capabilities. Workspace management handles items such as prompts, topics, locations, saved views, brand facts and content pillars, while content workflows handle briefs, drafts and content. AthenaHQ is a platform for measuring and improving how brands appear across AI answer engines.